**I can't tell if my Claude offering is promptable. What should I do before launch?**

*It feels borderline and we're close to going live.*

Contact your Anthropic account team before you go live. Describe three things to them:

* What end customers (your own customers) can enter
* What they see
* How you enforce the limit

Until you have an answer, treat the offering as promptable, the category for offerings where end customers give Claude open-ended instructions and get open-ended output. For Enterprise Frontier Safeguards (EFS), the promptable rule is that each end customer has to be eligible when you first serve them with EFS. The same rule covers zero data retention (ZDR), which is offered on certain models.